While reviewing a diff of the Model Context Protocol (MCP) definitions, Tomás, a backend engineer, notices that the tool-call request no longer lists its fields inline. He starts hunting for a new runtime behavior that his client must support.

This edit brings none. It follows SEP-1319, an MCP proposal created on 2025-08-08 (status Final) that refactors the specification document itself rather than protocol behavior. It moves request payloads, the data passed as `params`, into standalone named schemas that the RPC method definitions reference:

```ts
export interface CallToolRequestParams extends RequestParams {
  name: string;
  arguments?: { [key: string]: unknown };
}

export interface CallToolRequest extends Request {
  method: "tools/call";
  params: CallToolRequestParams;
}
```

The `name` and optional `arguments` fields are the ones that previously sat inline. Tomás can treat the diff as a reorganization of the specification and consult the current MCP specification and changelog for anything changed after SEP-1319 was finalized.